**`scroll_to` (Claude Messages API browser toolset)**

`scroll_to` is a browser toolset action in the Claude Messages API that scrolls an element into view. Its `target` is a `BrowserRefTarget`, meaning an element reference obtained from a prior `read_page` or `find` result. The input also accepts an optional `tab_id`, which defaults to the active tab when omitted. An example `BrowserScrollToInput`:

```json
{"target": {"type": "ref", "ref": "ref_7"}}
```